**Q: I administer Claude Code on Windows machines. Where is the managed settings file supposed to go, and is the ProgramData location still the right one?**

Claude Code 2.1.2 deprecated the ProgramData path and told administrators to migrate to a path under Program Files:

```
Deprecated: C:\ProgramData\ClaudeCode\managed-settings.json
Migrate to: C:\Program Files\ClaudeCode\managed-settings.json
```

The file name, `managed-settings.json`, is the same in both locations, so the move concerns the parent directory. Version 2.1.2 brought another change for Windows users as well. It added support for installations made with Windows Package Manager (winget), including automatic detection of those installations and update instructions for them.